A person who wants to create forms and manage the resulting data without leaving Claude can find a plugin for that purpose in the Claude marketplace. The listing sums up its scope in one line: "Create forms, analyze submissions, and download files". That plugin is Cognito Forms, and its page is claude.com/marketplace/plugins/cognito-forms.